**Q: We run a Claude Enterprise MCP tunnel in one cluster and want a second Helm install of the same tunnel. Can I just copy the values over unchanged?**

Copy the tunnel ID, the domain, and the routes, which must match the first install. Then add `gateway.replicaCount` to the new `values.yaml`, because all installs of the tunnel together must stay at three tunnel clients or fewer.

The value defaults to 2, and each pod runs one tunnel client. Two installs at the default would make four clients, which is one too many. If the first install uses the default, give the second a single replica:

```yaml
gateway:
  replicaCount: 1
```

Merge that line into the existing `gateway` key that already holds your routes.